# Glossary: Terms in the Managed Agents Event Stream (Rust SDK, Beta)

These entries cover names that appear in a Rust client for Claude Managed Agents. The event types live in `anthropic::types::beta::sessions::events`, and the methods are reached through `client.beta().sessions().events()`.

**`AgentToolUse`, `AgentMcpToolUse`.** Two of the three event kinds that report a tool call. A client replies to them only if they have paused, which shows as an `evaluated_permission` of `Ask`.

**`AgentCustomToolUse`.** The third kind. A custom tool is one that the client's own code executes, and its output goes back with `user_custom_tool_result`.

**Confirmation.** The reply to a paused call, built with `BetaManagedAgentsEventParams::user_tool_confirmation(id, decision)`. The same event serves all three call kinds. Its first argument is the `id` of the call.

**Decision.** The confirmation's second argument: `BetaManagedAgentsUserToolConfirmationResult::Allow` or `BetaManagedAgentsUserToolConfirmationResult::Deny`.

**`id`, `tool_use_id`, `custom_tool_use_id`.** Three field names for a tool call's identifier. The call event exposes it as `call.id`. The `UserToolConfirmation` event, which is the server's echo of a confirmation, has it in `tool_use_id` next to `result`. The `UserCustomToolResult` event has it in `custom_tool_use_id`.

**`stop_reason`.** A field of the `SessionStatusIdle` event, read with `idle.stop_reason.kind()`.

**`stop_details`.** A separate, optional field of the same event. If it is present, its `kind()` names why the session stopped early, a refusal being one example. Inspect it before leaving the loop, or the cause never reaches the log:

```rust
use anthropic::types::beta::sessions::events::BetaManagedAgentsStreamSessionEvents as Event;

// One arm of the match inside the stream loop:
Event::SessionStatusIdle(idle) => {
    if let Some(details) = &idle.stop_details {
        eprintln!("Stopped early: {}", details.kind());
    }
    if idle.stop_reason.kind() != "requires_action" {
        break;
    }
}
```